Customers of an online plant nursery complain that the garden-advice chat lags on some evenings. The Go developer keeps a spreadsheet of timings copied from log lines and still can't tell how much of each wait belongs to the calls to Claude. The team already has an observability platform where it would like to view them.

The Anthropic Go SDK supports OpenTelemetry tracing. A span is the record of one operation within a trace, and a tracer provider is the OpenTelemetry component that an application registers to produce spans. Once the application has registered a tracer provider, the SDK emits one span for every request that it sends. The registration is the condition for this behavior, so it belongs in the application's setup. The spans can then be sent to the team's observability platform; Anthropic's guide "Set up OpenTelemetry with the Anthropic SDK" covers that step.